**Q: How much can Opus 5.5 take in one request?**

Claude Opus 5.5, which you name in Claude API calls as `claude-opus-5-5`, has a context window of 1 million tokens. The context window is the most tokens a model can take in one request, and it includes Claude's answer, so your input needs to stay below 1 million tokens with room left for the reply. To see how many input tokens a particular request holds, count it first in Python:

```python
count = client.messages.count_tokens(model="claude-opus-5-5", messages=messages)
```

Many apps may want a lower limit of their own, such as 200,000 tokens, because longer requests cost more.